**Getting Paycor reports explained and HR content drafted in Claude**

A user who wants a Paycor report summarized, or a piece of Paycor process guidance explained, can ask Claude to do it, provided that the information is available. The same setup supports writing work: Claude can help with drafting HR-related content or transforming it, drawing on information that is accessible. What makes this possible is the Paycor WISE Assistant plugin from the Claude marketplace.